**Mapping out what can be done with a project document**

A backend developer is sketching a small client for the documents stored in Claude projects and wants to know how many methods it needs before writing any code. The Claude Compliance API offers three endpoints for project documents, all built on the same path and keyed by the document's ID:

```
GET    /v1/compliance/apps/projects/documents/{document_id}
GET    /v1/compliance/apps/projects/documents/{document_id}/metadata
DELETE /v1/compliance/apps/projects/documents/{document_id}
```

The first gets a document's content, the second gets its metadata without the content body, and the third deletes the document for compliance purposes. Reading and deleting share an identical path, so the HTTP method alone separates them. The metadata call is the only one with an extra path segment. Three methods, each taking a `document_id`, therefore cover the set.